**Planning note: a nightly report digest with Claude Opus 5.6 and web fetch (Python SDK)**

A team sends Claude Opus 5.6 a list of report URLs every night and asks for a digest. The reports change quickly, so the request bypasses the cache of the web fetch tool.

```python
client = anthropic.Anthropic()

response = client.messages.create(
    model="claude-opus-5-6",
    max_tokens=4096,
    messages=[{"role": "user", "content": "Summarize https://example.com/paper.pdf"}],
    tools=[
        {
            "type": "web_fetch_20260309",
            "name": "web_fetch",
            "max_uses": 5,
            "use_cache": False,
        }
    ],
)
```

**Freshness.** Left at its default of `true`, `use_cache` permits a stored copy that might lag behind the live URL. The tool caches to improve performance and avoid redundant requests, manages the cache automatically, and may change that behavior over time. Turning it off raises latency, so reserve it for rapidly changing sources or explicit user requests for fresh content. The parameter requires `web_fetch_20260309` or later; Microsoft Foundry deployments hosted on Azure support only `web_fetch_20250910`.

**Volume.** Going past the maximum number of fetch uses yields `max_uses_exceeded`, so size `max_uses` to the list. An exceeded rate limit is a different code, `too_many_requests`. An internal error appears as `unavailable`. Log the three separately.

**Size.** `content_too_large` has two triggers. One is a PDF that would carry the request over the PDF page or size limits, and PDFs or images already in the conversation count toward those limits. The other is content that isn't text, HTML or PDF and doesn't fit in the context window; that check does not apply to fetches from dynamic filtering, in which Claude filters content with code first. Removing earlier PDFs and images can let a refused PDF through.